**Programmatic tool calling**

Programmatic tool calling has Claude write code that calls an AI agent's tools, so that only the code's final result reaches Claude. The individual tool results stay out of what Claude reads, which makes the agent's requests smaller. The feature fits an agent that calls tools many times when a simple rule could decide which results to keep. An example of such a rule is keeping the 3 services that fail most out of 30 that were checked.